**Q: I'm new to the "Ship Your First Managed Agent" workshop and found a file called memory-seed/service-map.md. Is that a real production setup?**

No, it is sample data. The workshop lives in Anthropic's GitHub repository anthropics/cwc-workshops and uses a fictional e-commerce stack, which this file describes. It opens with a table giving each service's owning team, database and other dependencies:

| Service | Team | Database | Other dependencies |
|---|---|---|---|
| checkout | payments | db-primary | stripe-api |
| cart | storefront | db-primary | none |
| inventory | supply | db-inventory | redis cache in front of SKU lookups |
| auth | identity | none | idp.internal |

Notes after the table explain which services share a database. Checkout and cart both use db-primary, while inventory has db-inventory to itself and nothing else reads it.